**Redlines on a project plan: an invoice assistant with mid-session instructions**

*Plan, item 1:* "Run Claude Sonnet 5.6 on Amazon Bedrock and add rules with mid-conversation system messages."

*Redline:* Claude Sonnet 5.6 is missing from the Amazon Bedrock list for this feature, as are Claude Fable 5.2, Claude Mythos 5.2 and Claude Opus 5.6, even though all four have it on the Claude API. Amazon Bedrock lists Claude Fable 5.1 and 5, Claude Mythos 5.1 and 5, Claude Opus 5.5, 5 and 4.8, Claude Sonnet 5.5 and Claude Haiku 5.5, and only for the Messages API. Amazon Bedrock (`bedrock-runtime`) is listed separately, so confirm which of the two the plan means.

*Plan, item 2:* "In the Claude Managed Agents version on the Claude API, rewrite the agent's `system` field whenever finance changes a rule."

*Redline:* That field is fixed for as long as a session runs. Deliver the rule as a `system.message` event. It takes effect on the turn where it is sent and persists through all later turns.

*Plan, item 3:* "When a clerk asks for a total and wants only the figure, append the rounding rules in a system message after the question."

*Redline:* On Claude Sonnet 5.6 this order can produce a wrong result. The risk arises when a question requests only a calculation's result and a system message with instructions or reference text comes right after it. Move the rules into the user message, ahead of the question:

```json
{"role": "user", "content": "Round to two decimal places. What is 3 times 19.994? Give only the result."}
```